**How to get Claude data into a security or compliance tool through the Claude Compliance API**

The Claude Compliance API is the route by which Claude data reaches third-party security and compliance tools. Anthropic's Claude changelog describes what has to happen on Claude Enterprise and what data each offering provides.

1. Identify the tool that should receive the data. Integrated tools span identity, eDiscovery, data security, SASE, data loss prevention (DLP), SIEM and security operations, AI observability and telemetry, and AI security posture management.

2. Check which offering your organization uses, because this decides what the tool can receive. Claude Enterprise can make both conversation content and activity events available. The Claude Platform makes only activity events available.

3. On Claude Enterprise, have the Primary Owner of the organization turn on the Claude Compliance API. Anthropic names this role specifically as the one that enables it.

4. Connect the tool. Once the API is on and the connection is made, Claude can make conversation content and activity events from Claude Enterprise available to that tool.

For example, a team on Claude Enterprise that connects a SIEM tool after its Primary Owner has enabled the API can have both types of data made available there. A team on the Claude Platform connecting the same kind of tool would get activity events and no conversation content.